Files, documents, support tickets, batch operations, search and skills all appear in tool names on one finance connector for Claude. The skill tools are `load_skill`, `delete_user_skill` and `delete_system_skill`. The others are `google_search`, `get_batch_operation_status`, `create_support_ticket`, `read_documents`, `list_documents` and `attach_files`. All nine belong to the tool list of the Light connector, the Claude marketplace entry for the Light finance platform.